If another Verification Portal profile already manages the Claude Platform organization on your linked cloud account, refreshing that account doesn't link the organization. You can sign in as one of that organization's admins, or you can bring the problem to Anthropic support. You can recognize this case by the text that Anthropic's Verification Portal shows after **Refresh**: “The Claude Platform organization on this account is already managed under another Verification Portal profile”.